After editing a device profile, a Mac administrator finds that the **Claude** tab has gone from every test machine running Claude Desktop on a third-party platform (3P). He meant to turn on the combined chat-and-task experience and had typed `Standard`.

The capital letter is the cause. With MDM or a bootstrap server, the `desktopHome` key controls Unified Claude, and Claude Desktop reads a value it doesn't recognize, such as `Standard`, as `off`. The value `off` turns the Claude tab off. The correct entry is lowercase:

```json
{
  "desktopHome": "standard"
}
```

`standard` turns Unified Claude on, and it is also the value to use for turning it on in earlier versions of Claude Desktop. When a current version starts with `desktopHome` unset, it reads the key as `standard`.